The provider fields of a Claude API external key config identify the KMS (key management service) provider and its auth coordinates. They become effectively immutable once any workspace references the config. The reason is decryption: existing encrypted data needs the config in order to be decrypted. External key configs are organization-scoped CMEK configs, and the beta Update External Key endpoint accordingly does not allow `provider_config` to change after a workspace has attached.